**Q: What did Claude Code 2.1.287 change about messaging a busy session from `claude agents`?**

Two things. First, replies from `claude agents` arrive as queued messages. Second, slash commands sent while a turn is running now run when that turn ends. In 2.1.287 the one exception to that waiting was `/stop`.

A later Claude Code release added more exceptions: `/model`, `/effort` and `/rename` sent from `claude agents` to a busy background session apply right away, without a confirmation, instead of when the turn ends. On 2.1.287 itself, those three commands wait for the running turn like any slash command other than `/stop`.